The `fetchOptions` object customizes how the Anthropic TypeScript SDK makes its `fetch` calls while the `fetch` function itself stays in place. It holds `RequestInit` options and can be given at client creation or with an individual request; request-specific options take precedence over client options. Proxy configuration also lives here, using keys that differ by runtime: `dispatcher` on Node.js, `proxy` on Bun and `client` on Deno.

```typescript
const client = new Anthropic({
  fetchOptions: {
    // `RequestInit` options
  }
});
```